Eligibility decides whether an organization can run `claude-opus-5-6` with zero data retention. Without that eligibility, Claude Opus 5.6 needs data retained for 30 days, and on the Claude API any request that misses this condition gets a 400 error back. Organizations on zero data retention, along with those on a cloud platform, should therefore begin by reviewing the model-specific data retention requirements.